"Setup on other platforms" is the set of steps for offering Enterprise Frontier Safeguards (EFS) to customers on Claude Platform on AWS or on Claude Models on Google Cloud (Anthropic managed). EFS for customer traffic is a beta feature, on select models, that sends safety data to a bucket held by you or your customer. Despite the broad title, these steps don't cover every cloud. Amazon Bedrock has its own instructions, and so does Claude Models on Google Cloud (Google managed). For any other platform where EFS can be offered, contact your cloud provider's account team.